The compliance-check skill in Anthropic's Legal Productivity Plugin lists five areas of regulatory development to monitor. Regulatory guidance means new or updated guidance from supervisory authorities such as the ICO, CNIL, FTC and state AGs. Enforcement actions are fines, orders and settlements that signal regulatory priorities. Legislative changes cover new privacy laws, amendments and implementing regulations. Industry standards include updates to ISO 27001, SOC 2, NIST frameworks and sector-specific requirements. Cross-border transfer developments cover adequacy decisions, SCC updates and data localization requirements.